Members of an amateur astronomy club ask their chat helper about comets spotted in the last few days, and a volunteer has been pasting news articles into the prompt by hand. The helper calls the Claude API from C#, where the web search tool removes that chore. It works on the non-beta `client.Messages.*` endpoint.

Which class to use depends on the model and the platform. `WebSearchTool20260318` is the variant with dynamic filtering, and it is for Claude 4.6 and later models, Fable and Mythos included:

```csharp
var message = await client.Messages.Create(new MessageCreateParams
{
    Model = "claude-opus-5-6",
    MaxTokens = 1024,
    Tools = [new ToolUnion(new WebSearchTool20260318())],
    Messages = [ new UserMessageParam { Content = "Which comets were reported this week?" } ],
});
```

Three cases call for `WebSearchTool20250305()` instead: older models, Vertex, and Foundry deployments hosted on Azure. If the club later moves its helper to Vertex, the tool class has to change too.